**Where are the workload identity federation settings in the API?**

*We're moving CI over to workload identity federation (WIF) and I'd like to script the issuers and rules. What are they called in the SDK and CLI?*

Claude's Admin API exposes them as two resources, each with `create`, `list` and `archive`. Federation issuers are at `/v1/organizations/federation_issuers`, reached in Python through `client.beta.organization.federation.issuers`. Federation rules are at `/v1/organizations/federation_rules`, through `client.beta.organization.federation.rules`.

```bash
ant beta:organization:federation:issuers list
ant beta:organization:federation:rules list
```

The `ant` CLI accepts `create` and `archive` in place of `list` on both. Each resource requires an `org:admin` OAuth bearer token and rejects API keys. One rule can't be scripted: the rule with `oauth_scope: org:admin` that targets an `admin` service account for CI must be created by a human in the Claude Console.